**People keep flipping Claude's reply behavior in our Slack channels. Can I lock it, and who can still change it afterward?**

An Owner or a Claude Tag admin can lock it by setting **Channel member edits** to **Block**, scoped to a channel, a workspace, or all of Slack. Under **Block**, Claude declines to change **How Claude participates** (the per-channel setting for when Claude replies) when anyone asks in Slack. Channel members also lose the ability to change it on the channel's Configure page.

Two routes stay open. Owners and Claude Tag admins can still change the setting in Claude Tag admin settings, and a channel manager can still change it on the Configure page of a channel assigned to them.